**Getting permission verdicts for custom tools on Amazon Bedrock**

A Claude Managed Agents client that runs only allowed calls depends on each `agent.custom_tool_use` event stating its `evaluated_permission`. Two deployments attach a condition to that field: Amazon Bedrock and a self-hosted Claude Managed Agents server. On either one, an agent whose custom tools all omit a policy produces events with no `evaluated_permission` to check. The fix is in the agent's definition, where one or more custom tools must carry an explicit `permission_policy`. Its options are `always_allow`, `always_ask` and `auto`.